After submitting a transcript-cleanup job, a video captioning tool shows "sent" based only on its own clock. The developer would rather display a timestamp and identifier that come from the server.

Claude Managed Agents (beta) supplies both. The job is an outcome, a task plus rubric sent as a `user.define_outcome` event. That event is echoed back on the session's event stream with two server-assigned values, `outcome_id` and `processed_at`. The developer doesn't set either one when sending.

The tool reads the stream through `sessions.events.stream` or `sessions.events.list`, finds the echoed `user.define_outcome`, and saves both values with the job. It can show `processed_at` in place of its local time. The `outcome_id` also appears on later grading events such as `span.outcome_evaluation_start` and `span.outcome_evaluation_end`, so the tool can match those to the right job.